**Q: What fields do I get when Claude asks to run my Wolfram Alpha tool? I need to know what to read to dispatch the call.**

The request arrives as a `tool_use` content block. In the Claude Cookbook recipe "Using the Wolfram Alpha LLM API as a tool with Claude" (April 3, 2024), which uses the Anthropic Python SDK with the model set to `claude-haiku-5-5`, that block has four fields:

- `id`: an identifier that starts with `toolu_`, such as `toolu_011CkyJcwahqGaL513uFhdYJ`
- `name`: the tool being requested, here `wolfram_alpha`
- `input`: an object with the arguments, such as `{'search_query': 'square root of 1764'}`
- `type`: `'tool_use'`

The recipe's dispatcher takes a tool name and a tool input, and `wolfram_alpha_query` is its function that calls the Wolfram Alpha LLM API:

```python
def process_tool_call(tool_name, tool_input):
    if tool_name == "wolfram_alpha":
        return wolfram_alpha_query(tool_input["search_query"])
```